A wedding florist named Priya has been invited to speak to a trade association about pricing. She has fifteen years of opinions and not one document, only a few lines jotted on her phone. She's been putting off the slides until she writes something proper.

Claude Slides, the feature that builds decks in a conversation with Claude, doesn't need files to begin. Priya can paste in her rough notes as they are, or use dictation or voice mode to talk through what she wants to say.

The order of steps is short. First she gives Claude the notes or the spoken version. Next she asks for an outline and corrects it, perhaps moving her story about underpriced centerpieces to the start. Once the outline is right, she asks Claude for the deck.